**I thought the Compliance API logged every local session regardless of an organization's agreement with Anthropic. Wrong?**

Wrong, yes. The data handling arrangement affects what gets captured from local sessions, meaning sessions that run on users' machines.

- **Zero data retention (ZDR):** A local session for which ZDR is in effect is not captured by the Compliance API, so there is no transcript to retrieve.
- **HIPAA readiness:** When an organization has it enabled, the Compliance API captures only Cowork and Claude Code local sessions, and it stores their transcripts for 30 days.

That 30-day period is much shorter than the 6-year default that otherwise applies to local session transcripts.